**Which skills are available after a reload?**

After reloading skills in a TypeScript Agent SDK session, an application can read the resulting set straight from the response. The skills arrive as an array of `SlashCommand` entries, matching the format that `supportedCommands()` uses, under the key `skills`:

```typescript
{ skills: SlashCommand[] }
```

The method that performs the reload is `reloadSkills()`, and its return type is named `SDKControlReloadSkillsResponse`.